**Setting the workspace for AnthropicGoogleCloud**

*Using Claude Models on Google Cloud (Anthropic managed) from Python. How do I tell the client which workspace to use? Also, is this client past beta yet?*

`AnthropicGoogleCloud`, the Anthropic Python SDK's client for that offering, is in beta. Its dependencies come from `pip install "anthropic[google_cloud]"`.

To specify the workspace, pass `workspace_id` when you construct the client, replacing the placeholder with your real ID:

```python
from anthropic import AnthropicGoogleCloud

client = AnthropicGoogleCloud(workspace_id="your-workspace-id")
```

The other route is the environment. Set `ANTHROPIC_GOOGLE_CLOUD_WORKSPACE_ID` in place of the constructor argument:

```bash
export ANTHROPIC_GOOGLE_CLOUD_WORKSPACE_ID=your-workspace-id
```

The variable suits deployments where you would prefer not to write the ID into your Python code.